**A colleague told me the Ambiguous plugin for Claude has nothing for CRM or mail. True?**

That's mistaken. The tools listed for the Ambiguous plugin in the Claude marketplace include entries for CRM, for mail and for general collaboration. `add_deal_line_item` and `add_pipeline_member` belong to the CRM side. For mail, the list shows `add_forwarding_address` and `add_mail_thread_comment_reaction`. Collaboration tools include `add_shared_drive_member`, `add_team_member`, `ack_mentions_activity` and `ack_thread_activity`. Both CRM and Mail are also named among the 17 productivity apps that make up the Ambiguous workspace, alongside Docs, Chat, Sheets and Calendar.